A freelance analyst has an Anthropic API key and an environment ID in her shell variables. She wants to change the environment's explanatory text from a terminal without writing a program.

One curl command to the Claude API's beta Update Environment method does it:

```bash
curl https://api.anthropic.com/v1/environments/$ENVIRONMENT_ID \
    -H 'Content-Type: application/json' \
    -H 'anthropic-version: 2026-10-21' \
    -H 'anthropic-beta: managed-agents-2026-04-01' \
    -H "Authorization: Bearer $ANTHROPIC_API_KEY" \
    -d '{"description": "Python environment with data-analysis packages."}'
```

The request is a POST to `/v1/environments/{environment_id}` on `api.anthropic.com`. The key travels as a bearer token in the `Authorization` header, `anthropic-version` carries `2026-10-21`, and `anthropic-beta` carries `managed-agents-2026-04-01`. A successful call returns status 200 with the environment as a `BetaEnvironment` object. Claude Platform on AWS and Google Cloud (Anthropic managed) use different URLs and credentials.